**Q: What happens if a write fails halfway through a seo-ai-visibility catalog refresh, and how would I know which products were changed?**

A: The rule in this skill, part of Anthropic's Small Business plugin, is to stop on the first surprise. If a write to the store errors, or a field comes back different from what was sent, Claude is to stop the run and report the problem instead of continuing through the remaining batches of product rewrites. Visibility into what changed comes from a second rule: Claude reports on every batch, listing which products were applied, which were skipped and which failed, with product names. The owner can use those named lists to see the state of each product in a batch.